A logistics copilot on `claude-opus-5-6` shows route maps from a remote tool. The header is `mcp-client-2026-11-21` and the files are ordinary PNGs, yet maps began disappearing after the team added a finance server to the same request.

The MCP connector (beta), which links the Messages API to remote Model Context Protocol (MCP) servers, can leave images out for reasons unrelated to the file:

- The tool returns the image after a fallback model has taken over.
- Tool result clearing is turned on in the request.
- The request includes a tool or MCP server that the API recognizes as a health or finance service.
- The organization or workspace uses customer-managed encryption keys, Access Transparency or zero data retention.

The third item is the likely suspect here. These conditions can cause an omission, and when one happens a `text` block replaces the map.